When Anthropic has verified the identity of a plugin's developer, the Claude plugin marketplace shows that plugin's developer tier as Verified. One listing with this tier presents itself under the tagline "Stage. Verify. Promote." That listing belongs to Vouch, and its address is claude.com/marketplace/plugins/vouch.